**Tampered thinking signature error**

A tampered-signature error on the Claude API starts with the same clause as the history-editing error but lacks the sentence "The block is bound to a different conversation":

```
messages.N.content.M: Invalid `signature` in `thinking` block.
```

Without that sentence, the message means that the thinking block's signature was tampered with. It is always a 400. The beta setting `thinking.block_binding.prefix_mismatch_behavior`, which governs blocks affected by edits to the system prompt, tools or earlier messages, makes no difference to it, whatever its value.